**Troubleshooting: the wrong model, or a model error, in a self-hosted session on Bedrock or Agent Platform**

This entry applies to Claude Code self-hosted environments (public beta, Team and Enterprise plans) whose runner, the process that starts sessions on your infrastructure, sends model requests to Amazon Bedrock or Google Cloud's Agent Platform.

*Symptom: `ANTHROPIC_MODEL` is set on the runner, but sessions ignore it.* This is expected. The runner strips `ANTHROPIC_MODEL` and `ANTHROPIC_DEFAULT_MODEL` from the environment it hands to sessions, even though the providers' setup examples set `ANTHROPIC_MODEL`. Anthropic's control plane sends each session's model, and Claude Code falls back to its default for the provider when a session starts without one.

*Symptom: an alias such as `opus` resolves to a version you didn't want.* Set the provider's per-family pinning variables in the runner's environment. These do reach sessions. They control what an alias resolves to and have no effect on a full model ID.

*Symptom: a message fails with an error that names a model.* Your cloud account may not serve that model. Enable three groups: the models developers can choose, the background model, and the classifier model that auto mode uses. On Amazon Bedrock, also allow each one in your policy.

*Symptom: you aren't sure the provider is in use.* Ask Claude to run this inside a session:

```bash
env | grep -E 'CLAUDE_CODE_USE_(BEDROCK|VERTEX)'
```

A line setting either variable to `1` proves that the variable reached the session. It says nothing about traffic. For evidence of the requests themselves, look in your cloud account's own metrics or request logs.